**Q: Can I make Claude Desktop's model picker show just the 1M context version when it's served from our Claude apps gateway?**

Yes. Set `modelPrefer1mContext` to `true` in the managed policy's `desktop` block in `gateway.yaml`, the block that holds Claude Desktop settings. This example puts it on the `match: {}` catch-all policy:

```yaml
managed:
  policies:
    - match: {}
      desktop:
        modelPrefer1mContext: true
```

The picker then shows only the 1M option, which is the model's `[1m]` variant. Members' machines need Claude Desktop 2.31226.0 or later for this setting. The gateway offers the 1M option automatically for eligible models when the server runs Claude Code v2.1.284 or later.